Checking whether a given AWS region is supported takes a different form for each AWS route to Claude. With Amazon Bedrock, in either the `bedrock-mantle` or the `bedrock-runtime` integration, you consult the Amazon Bedrock regions list. With the Anthropic-operated alternative, the test is whether the region is an AWS commercial region, because all of those are covered by Claude Platform on AWS.